**Q: I'm new to Clinical Trial Forecast. Where do my trial records and papers end up, and can only some steps read them?**

Every step may use them. In Clinical Trial Forecast, a skill in Anthropic's anthropics/life-sciences repository, the run's files are either attached to the task or packed into the skill's `data/` folder. They are laid out like this:

- Registry records are under `raw/ctgov/`.
- Documents, meaning papers, protocols and regulatory documents, are under `sources/docs/`.
- Those documents are listed in `sources/INDEX.tsv`.

A run set up on files only uses nothing else.